# A conversation before adopting Enterprise Frontier Safeguards

*A platform lead and a storage engineer discuss what the feature asks of their infrastructure.*

**Lead:** What status does this feature have?

**Engineer:** Enterprise Frontier Safeguards is in beta. It's available under our agreement with Anthropic, such as the Internal use only terms, the Commercial Terms of Service and the Service Specific Terms.

**Lead:** And what arrives on our side?

**Engineer:** Safety Cases. Each one asks us to investigate a set of messages. Anthropic writes a JSON file and the Transcripts it has to our bucket, we put a response file in that bucket, and Anthropic closes the case.

**Lead:** Which bucket?

**Engineer:** The one we pick under **Safety Case and Transcript storage**, called the Case bucket. It can be on Amazon S3 or Google Cloud Storage. If we use Cloud Storage with the Claude Console's Terraform file, paths begin with a folder named after our Anthropic organization ID.

**Lead:** On S3, I'd change the bucket's notification settings so we hear about new files.

**Engineer:** Anthropic doesn't recommend that. Once the setup file is deployed, it asks us to leave the configuration alone except for setting `ReviewExpiryDays`. Lifecycle rules are off limits for direct edits too. Dropping a required rule or adding an expiry rule makes the bucket fail **Test setup** or a later check.

**Lead:** Then how do we learn about a new case?

**Engineer:** One option is a recurring job. On S3 it lists `review-cases/` and `review-notices/`, where Safety Notice files go, with `ListObjectsV2`, compares each list with the previous run's, and alerts on every new object. On Cloud Storage it calls the JSON API's `Objects: list` method on `<organization ID>/review-cases/` and `<organization ID>/review-notices/`, and likewise alerts on each new object.